**How to get computer use in the Claude Code CLI on a Team or Enterprise plan**

Computer use gives Claude control of apps and the screen on a Mac, so it can launch a build, click through it and take screenshots. For Team and Enterprise plans the feature is in public beta, and it carries two requirements that Pro, Max and Ultra subscribers don't have: a minimum version and an organization-level approval. These steps assume macOS 14 or later, an interactive session and a claude.ai login.

**Step 1: Confirm the plan.** Inside Claude Code, run `/status`. It confirms your subscription, which tells you whether the Team and Enterprise rules apply to you.

**Step 2: Check the version.** From the shell, run:

```bash
claude --version
```

Team and Enterprise users need v2.1.336 or later. If the number printed is lower, update Claude Code before going on.

**Step 3: Get approval from an Owner.** An Owner has to turn on computer use for the organization. Until that happens, the built-in `computer-use` MCP server stays out of the `/mcp` list, even on a current version. Ask an Owner to confirm that you have access.

**Step 4: Start a new session.** Once the Owner confirms, open a fresh Claude Code session and run `/mcp`.

**Step 5: Retry if it's still absent.** When `computer-use` doesn't show up in that first new session, start another one and look again.

**Step 6: Enable the server.** The server is off by default, so turn on `computer-use` in `/mcp` once it's listed.